**`tenant_restriction_header_invalid` (Claude for Government error)**

`tenant_restriction_header_invalid` is the error code, paired with HTTP 400, that Claude for Government uses to reject a malformed `Anthropic-Allowed-Tenant-Ids` header. That header is the comma-separated allowlist of tenant IDs that an agency's network proxy injects to limit which tenants can be reached from its network. Rejecting a malformed value is deliberate: it makes a misconfigured proxy fail visibly rather than silently allow everything through.